**Enable Claude Tag in Slack** is the organization default that an owner controls on the **Slack** page of Claude Tag settings in claude.ai. Once the owner has turned it off as part of limiting Claude to approved channels, a Slack channel that Claude is invited to later inherits the default. Claude therefore stays off in that channel.